A museum's marketing coordinator is planning an atmospheric loop and cannot decide between a very short version and a longer one. She needs to know which lengths are allowed and how length changes the bill. In QuickDesign, the Kling 3 Pro video model accepts durations from 3 to 15 seconds. Its pricing type is `duration_lookup`, which means each duration has its own discrete cost. The QuickDesign skill says to check that cost before submitting a job, using this command with the number of seconds in place of `<n>`:

```bash
quickdesign cost kling-3-pro -d <n>
```

To compare an eight-second loop with a twelve-second one, she runs it with `-d 8` and again with `-d 12`. A twenty-second clip lies outside the 3 to 15 second grid for Kling 3 Pro.